An identity administrator at a university keeps a hand-written list of which roles go with which group, and she suspects it has drifted. A contractor's script was meant to help, but it treats the role value as a single piece of text.

The Claude API's Get RBAC Group endpoint fetches one RBAC Group by ID, and in its example response `role_ids` is an array of role IDs. The example ID carries the prefix `rbac_role_`:

```json
"role_ids": [
  "rbac_role_016J8xVtKpDq3Wy9ZmN2hR4s"
]
```

The example array has just one entry, yet it is still a list, so the script should loop over it. She can call `GET /v1/organizations/rbac_groups/{rbac_group_id}` for a group and compare the returned IDs with her notes. The university must be a Claude Enterprise organization, because the RBAC Groups API is limited to those.